Failing tests should appear in a Claude Fable 5 report together with their output, and a skipped step should be mentioned as skipped. Finished, verified work deserves a plain statement with no hedging, while unverified work needs an explicit flag. These expectations for long autonomous runs belong in a progress-grounding prompt, which includes this line:

```text
Only report work you can point to evidence for; if something is not yet verified, say so explicitly.
```